**Unreadable coaching in a chess-lesson generator**

Students of an online chess school get lesson plans from `claude-sonnet-5`, which consults `claude-opus-5-6` along the way. The developer opens the response hoping to study the stronger model's suggestions and finds nothing legible.

This is expected behavior of the Claude advisor tool (beta, header `advisor-tool-2026-03-01`), where a faster executor model asks a higher-intelligence advisor model for guidance. With `claude-opus-5-6` as advisor, the `advisor_tool_result` block holds encrypted advice: the executor can read it, and the application cannot. To read the advice himself, the developer changes the advisor to `claude-opus-4-8` in the Messages API `tools` entry:

```json
{"type": "advisor_20260301", "name": "advisor", "model": "claude-opus-4-8"}
```

The request's top-level `model` remains `claude-sonnet-5`. Readability follows from the choice of advisor model.